**`anthropic.types.beta.BetaMessageParam`: two extra type-checking rules**

`anthropic.types.beta.BetaMessageParam` in the Anthropic Python SDK v2 has two type-checking changes that the non-beta `MessageParam` does not share. First, `clear_at` and `output_config` are keys of `BetaSystemMessageParam`, so a user or assistant message can't have them. Second, `content` is optional on the system type, which makes pyright report `message["content"]`. Either confirm that `message["role"]` is not `"system"`, or read the value this way:

```python
content = message.get("content")
```